**Q: Do workspace-level bundles and channel-rule bundles reach Slack Connect channels?**

Generally not. In a Slack Connect channel, meaning a channel your Slack workspace shares with another company, Claude Tag doesn't apply a bundle that the channel inherits from its workspace or from the **Slack** page under **Claude's access > Channels**. A bundle attached by a channel rule doesn't apply either. The exception is a bundle attached specifically for Slack Connect channels, which does apply.

A bundle attached directly to the channel is treated differently: it applies unless it's set to apply only in channels with guests. Whenever a bundle does apply, Claude can use its connectors and repositories for anyone it answers there, the other company's people included.